**Decision guide: when a jurisdiction caveat changes the baseline**

The element templates used by the claim-chart skill in Anthropic's litigation-legal plugin are baselines, not controlling law. Several carry caveats that call for a check of local law before the elements are mapped.

**If the count is negligent misrepresentation,** the baseline from Restatement (Second) of Torts § 552 asks for a misrepresentation of material fact, no reasonable grounds for believing it true, intent to induce reliance (or a statement made in the course of business for guidance of others), justifiable reliance, and damages proximately caused. Check whether the jurisdiction demands a fiduciary or special relationship, since some do and others do not. Check also whether the loss is purely economic, because the economic loss rule may bar recovery.

**If the count is tortious interference with prospective economic advantage,** the § 766B baseline covers an economic relationship with probability of future economic benefit, the defendant's knowledge of it, intentional and wrongful (independently tortious or unlawful) acts designed to disrupt, actual disruption, and damages. In California and several other states, look for conduct that is "independently wrongful": a separate wrongful act beyond the interference itself.

**If the count is defamation,** three local questions arise. Per se / per quod distinctions vary, some states make a retraction demand a precondition, and anti-SLAPP statutes in many states change the burden at an early stage.

**If the count is breach of fiduciary duty under Delaware's framework,** note that it distinguishes duty of care and duty of loyalty (including good faith), treats the business judgment rule as a presumption, and applies entire fairness review in conflict transactions. A derivative claim faces significant added procedural elements from demand futility and derivative standing rules.